Who the client and counterparty are, what type of matter it is, the key facts and any overrides all go in `matter.md`. Events, decisions, drafts and reviews are logged by date in `history.md`, loose working notes go in `notes.md`, and skill outputs for the engagement can be kept in an optional `outputs/` subfolder. Together these make up one matter's folder, `matters/<slug>/`, as laid out by the matter-workspace skill in the privacy-legal plugin of Anthropic's claude-for-legal repository.